To trim its requests, a ski resort's operations bot sends Claude only the tools relevant to the current step. After the morning's `groom_slope` job ends, that custom tool drops off the list. The next Messages API request, a simple weather question, fails with the 400 error `only when the call's tool is a custom tool that the request defines`.

The job had been an async call, and its running result (`status: "running"`) is still in `messages`. As long as it's there, every request must define the custom tool, even though the call is over.

Put the `groom_slope` definition back and keep it in later requests. Deleting only the late result, the one that followed the running result, won't clear the error, since the running result needs the definition too. The error's path points to that running result, which can be old even when the request sends no new result.